A load test of a parcel-locker support bot ran wild one afternoon and created hundreds of throwaway note containers, some of which a teammate has since archived. The developer wants exactly that afternoon's batch, without downloading everything and comparing timestamps in a script.

Those containers are memory stores in Claude Managed Agents (beta), and ListMemoryStores can do the narrowing. `created_at_gte` sets the earliest creation time, `created_at_lte` sets the latest, and `include_archived` controls whether archived stores appear in the results:

```
GET /v1/memory_stores?created_at_gte=<test start>&created_at_lte=<test end>&include_archived=true
anthropic-beta: agent-memory-2026-07-22
```

Because part of the batch was archived, `include_archived` matters here as much as the time window. Each store found can then be removed with `DELETE /v1/memory_stores/{memory_store_id}`, and deletes still work through the API on archived stores.